**Q: Is using our own CA with MCP tunnels in Claude Enterprise more restricted than the tunnels themselves? I had assumed its availability was narrower.**

It isn't narrower. Using your own certificates has the same availability as MCP tunnels, so where MCP tunnels are available to you, this approach is too.

"Your own certificates" covers two options. In the first, you create the certificate authority (CA) and the tunnel stack's setup component issues and renews the server certificate. In the second, you create the CA and also issue and renew the server certificate for the stack's proxy. Both need someone with the Owner or Primary Owner role to add the CA in claude.ai.